# Usual order and early removal, side by side, for an MCP tunnel's old install

A Claude Enterprise MCP tunnel changes its certificate option by replacing the first install with a second. The first install can leave at one of two points, and added hosts (extra Docker Compose hosts added from an install, called their first host) are handled differently in each.

| | Usual order | Early removal |
|---|---|---|
| First install leaves | After the second passes the setup page's tool call test | Before the second is set up |
| Added hosts of the first install | Each is removed and added again from the second install, before the first install goes | Removed first, ahead of the first install |
| Hosts join the second install | After the test passes | After the test passes, with the second install as first host |

The early column applies only when three statements about certificate authorities (CAs) are all true:

- The CA that the second install needs isn't on the tunnel yet.
- The tunnel's second CA is used by another install.
- The first install shares its CA with no other install, added hosts aside.

One false statement puts you in the usual column.

In the usual order, the hosts need moving because setting up the second install leaves them on the first install's CA. Each removal and re-add uses that host's own name and directory.

Both columns treat the old CA alike. An Owner (Owner or Primary Owner) revokes it as part of removing the first install, and does so only if nothing else uses it. Revoking a CA that is still in use makes requests fail.